**We're building a shop assistant on the Claude API, and it should quote today's prices and look things up in our inventory database. How does Claude get at that information?**

It needs a tool to fetch it. Current prices, today's weather and the contents of a database are all fresh or external data, and the rule extends to anything that lies outside Claude's training data or is specific to your system. For your inventory, define your own tool: you supply a schema, Claude requests a lookup through a `tool_use` block, your code runs the query, and you return the output in a `tool_result` block. Claude then continues the conversation with the data you sent back.